**`anthropic.session.outcome_evaluation.result`**

The `anthropic.session.outcome_evaluation.result` attribute is a `string` that gives an evaluation iteration's result on the `anthropic.session.outcome_evaluation` OpenTelemetry span, which the Claude API emits for Managed Agents sessions. It takes one of five values: `satisfied`, `needs_revision`, `max_iterations_reached`, `failed`, or `interrupted`. The result determines the span status. An `interrupted` result leaves the status unset, and each of the other four, `failed` included, produces `OK`.